An admin panel for a language-learning app has a "Stop job" button that halts bulk generation of practice sentences. The Java developer wrote a test that expects the job to read as finished right after the click, and the test fails.

The test has the wrong expectation. With the Message Batches API, which runs Messages API requests asynchronously, the Claude Java SDK's `cancel` call returns a `MessageBatch` whose `processingStatus()` shows `canceling`:

```java
MessageBatch canceled = client.messages().batches().cancel(batch.id());
System.out.println(canceled.processingStatus()); // canceling
```

The panel can therefore show "canceling" after the click. To check whether a batch has ended, the code fetches it again with `client.messages().batches().retrieve(batch.id())` and compares its status to `MessageBatch.ProcessingStatus.ENDED`. That comparison uses `equals`, because `processingStatus()` returns a class and not a Java enum.